A code reviewer notices that a teammate's video bot ignores return values at startup and asks what it should do when setup or joining fails.

The Zoom plugin's session-join example for the Zoom Video SDK on Linux handles the two failures differently. `initialize()` returns a `ZoomVideoSDKErrors` value, which is compared with `ZoomVideoSDKErrors_Success`; on failure the program only destroys the SDK object and exits. `joinSession()` signals failure by returning a null `IZoomVideoSDKSession*`. At that point the SDK is initialized and a delegate exists, so the example also calls `cleanup()` first and deletes the delegate last.

```cpp
ZoomVideoSDKErrors err = video_sdk_obj->initialize(init_params);
if (err != ZoomVideoSDKErrors_Success) {
    DestroyZoomVideoSDKObj();
    return 1;
}

IZoomVideoSDKSession* session = video_sdk_obj->joinSession(session_context);
if (!session) {
    video_sdk_obj->cleanup();
    DestroyZoomVideoSDKObj();
    delete delegate;
    return 1;
}
```